**Q: More specific prompts are always better with Claude Fable 5. True?**

The author of the claude.com article "A field guide to Claude Fable 5" (July 6, 2026) would disagree, calling the job of instructing Claude "a delicate balance." By the author's account, if you are too specific, Claude Fable 5 will follow your instructions even when a pivot may be more appropriate. If you are too vague, it will often make choices and assumptions drawn from industry best practices, which may not fit your task. The author says that failing to account for your unknowns, the gaps between your instructions and the real constraints of the work, makes you fail in both ways.